**Q: I've re-entered the mail password three times on our self-hosted Managed Agents server and still see `the server offers no sign-in form this sender can use`. What else could it be?**

The change belongs on the mail server. A self-hosted Claude Managed Agents server reports this error when the mail server offers no sign-in method it can use. Enable either `PLAIN` or `LOGIN` sign-in on the mail server, and then restart the Managed Agents server.

Editing the password is the remedy for another message, `the server answered 535`, which calls for correcting `mail.username` or the password. To see which of the two you have, read the server log or use the `check-mail` command, which shows the mail errors.